**Q: We fire off the same Managed Agent only a few times a day. Will each job cost more than it would under steady traffic?**

Expect it to. On Claude Managed Agents, a session's first request reads the agent's shared system prompt and tools from the cache when another session of the same agent ran in the previous 5 minutes. Jobs spaced hours apart don't meet that condition. Anthropic measured the difference on Chartography, a chart-reading benchmark: a chart run on its own cost about $0.03 USD more with Claude Opus 5 or Claude Opus 5.5, and about $0.12 USD more with Claude Fable 5.1. Anthropic's per-chart costs assume routine use with that cache read, so add the difference for isolated runs.